Two servers share the load for a concert-ticketing assistant on Claude Fable 5.1. One of them summarized a conversation, kept the recent turns and removed their reasoning in memory. The other rebuilds the chat from the database, where that reasoning still sits, and sends a different history.

Claude Fable 5.1 has preserved thinking, so the Claude API verifies replayed `thinking` blocks against the conversation as sent. For client-side compaction with a verbatim tail, the strip should be a deterministic function of the stored compacted transcript: every assistant turn older than the compaction boundary goes out without its `thinking` and `redacted_thinking` blocks. The same bytes then leave on every later request and after a restart.

Because this harness re-derives transcripts from a store that still holds the thinking, it needs a recorded marker. Saving the boundary with the conversation lets both servers produce the same result.